A Claude subscriber who has usage credits enabled may wonder which balance Claude Agent SDK requests spend first. Usage credits aren't touched while the plan's dedicated Agent SDK allowance still has value left, because that allowance comes ahead of every other source. Its name is the Agent SDK monthly credit, and it is available from June 15, 2026 to eligible users on Pro, Max, Team, and Enterprise plans who claim it.